Ingrid set her travel-research task to **Skip all approvals**, yet Claude keeps asking about each site in her browser. Her admin finds that she runs a version of Claude Desktop on third-party (3P) between 20.10192.0 and 20.12914.0.

In that range, Claude in Chrome, Anthropic's browser extension, uses most sites without asking in such a task only when both conditions hold: the `autoModeEnabled` setting is `true`, and the task's model supports Auto mode. The admin checks both.

If either fails, Claude asks in those versions until February 16, 2027, when Claude Code's built-in safety check ends for all organizations. After that date, Claude uses most sites without asking. In every mode, Claude still asks before each action on a site that Anthropic rates as high-risk, and it can't use blocked sites.